**Plain `@`, `@file://` and `@data://` compared**

An `@` file reference tells `ant`, the CLI for the Claude API, to inline a file's contents into a request field. With the plain `@` form, the CLI detects the file type and base64-encodes binary files automatically. Two longer prefixes force a specific encoding in place of that detection. `@file://` sends the contents as plain text, and `@data://` sends them as base64.